Not everything the Claude API sends back is JSON. A developer on an architecture firm's project portal, who holds a file's ID and wants its contents, wonders which typed model class will come back. None does: the Anthropic C# SDK treats this as a binary response, meant for API output that shouldn't necessarily be parsed, such as non-JSON data. Methods of this kind return an `HttpResponse`. Downloading a file is one of them. `client.Files.Download` takes a `FileDownloadParams`, found in the `Anthropic.Models.Files` namespace, with the ID placed in `FileID`.

```csharp
using System;
using Anthropic;
using Anthropic.Models.Files;

AnthropicClient client = new();

FileDownloadParams parameters = new() { FileID = "file_id" };

var response = await client.Files.Download(parameters);

Console.WriteLine(response);
```